**Pre-Release Checklist After Upgrading a Message Serialization Layer**

Changing how an app stores and rebuilds messages can break preserved thinking without anyone intending an edit. Preserved thinking, on Claude API models such as Claude Haiku 5.5 and Claude Fable 5.2, requires that the system prompt, tools and messages ahead of each `thinking` block match what its `signature` recorded. Work through these items before shipping.

- [ ] **Confirm the check is active.** Run `drop_block_probe.py` with `--self-test`. It is a three-request proof and exits non-zero if the check is not running, so stop on a failure. Both migration scripts are dependency-free Python 3; only the probe's live modes require credentials, and neither script prints them.
- [ ] **Search the code.** Run `prefix_diff.py` with `--scan` to grep the repository for common causes.
- [ ] **Compare captured requests.** `prefix_diff.py` diffs consecutive bodies in the checked parts and labels each difference in the API's terms.
- [ ] **Ask the API.** Replay a captured conversation through `drop_block_probe.py` with the controls on, and read its record of what was dropped and why, by turn and by conversation.
- [ ] **Fix round-trip drift.** If messages change after passing through an SDK or the app's domain model, the break is accidental (Tier 1). The product gains nothing from it, so remove the edit.
- [ ] **Fix vanishing reminders.** A reminder injected on one turn and stripped on the next is fixable (Tier 2). Convert it to the append-only recipe so that nothing already sent is taken back.
- [ ] **Leave non-edits out of the report.** `cache_control` markers, a reordered `tools` array and a mid-conversation model switch are Tier 0. A switch goes through a separate model check and does not alter the prefix.